**We've been calling Zoom's API for years and are now wiring up live streaming. Which granular scopes do the livestream endpoints list?**

The "Live streaming" table in the granular OAuth scopes reference of the partner-built Zoom plugin for Claude covers four endpoints. Updating a livestream uses `meeting:update:livestream`, updating livestream status uses `meeting:update:livestream_status`, and getting livestream details uses `meeting:read:livestream`. Each of those three is also listed with `:admin` and `:master` suffixes. The fourth endpoint, which gets a meeting's join token for live streaming, uses `meeting:read:live_streaming_token`. Its one suffixed variant is `meeting:read:live_streaming_token:admin`, and no `:master` form is listed for it.